Marta runs a small travel agency and built a booking assistant on the Claude API. She gave it two tools, one that looks up a customer's reservation and one that checks the weather at a destination. When a customer asks whether it will rain on their trip, her code runs the first tool and then prints a reply that still wants more information.

Her app assumes one tool call per question. With several tools available, Claude may need to call them one after another to answer a single question, because the result of the first tells it what to ask next. This is multi-turn tool use: several tool requests arrive before the final answer. Marta's application has to handle that sequence automatically, running each requested tool, returning its result, and calling Claude again until an answer comes back.